**Briefing: Removing Things from Phished through Claude**

*What is the connector?*
Phished appears as a connector in the Claude Marketplace on claude.com, where the listing describes it as "Phished's entire ZIR app at your fingertips directly in Claude." It works on a Phished tenant, the user's own Phished environment, and its tools include a group whose names begin with `delete-`.

*How is a recipient removed?*
Two tools are listed for this job. One is `delete-recipient` and the other is `delete-recipient-by-email`.

*Which tools remove other people or organizational units?*
An administrator is removed with `delete-administrator`. For departments the tool is `delete-department`, and for locations it is `delete-location`.

*Can content be deleted?*
Yes. The connector includes `delete-landing-page` for landing pages, `delete-email-branding-template` for email branding templates and `delete-button-response` for button responses.

*What about configuration?*
SMTP profiles are removed with `delete-smtp-profile`, and entries on the allow or block list are removed with `delete-allow-block-list-entry`.

*Is there a tool for reports?*
The listing names `delete-activation-report`, which deletes an activation report.

*How are the names formed?*
Every tool in this group starts with `delete-` and continues with the object in lowercase, hyphenated words. In `delete-recipient-by-email`, a further `-by-email` follows the object and separates it from the shorter `delete-recipient`.